**Decision guide: getting a Claude Design prototype to match your product**

Claude Design, which builds clickable prototypes from a conversation, produces different results depending on whether it has your real components. With them, the prototype uses the same buttons and forms as the product and matches what engineers will build. Without them, Claude draws its own version, and that version only looks similar. Two routes lead to a prototype that matches the product.

**Route 1: set up a design system (recommended).** A design system holds your colors, type and components in one place in Claude. Choose it when a whole team will be starting designs. After an organization has set a default design system, Claude applies it to any design the team starts. The default is not binding on individuals: each teammate may set a default of their own instead, or switch the organization's default off for themselves.

**Route 2: ask from Claude Code in the repository.** Start a Claude Code session inside your project and request the design there. Claude can read the code and pick up the colors, type and spacing already in use. This route requires no setup.

| Situation | Route |
|---|---|
| The team should get matching prototypes from any design it starts | Design system, set as the organization's default |
| One teammate needs a different default from the rest of the organization | That teammate sets their own default |
| One teammate doesn't want the organization's default applied | That teammate turns it off for themselves |
| No design system exists yet and you can work in the repository | Claude Code session in the project |